**Q: Which hints can an MCP tool carry to describe its behavior? Is that list considered final?**

As of the MCP Tool Annotations Interest Group charter dated 2026-04-20, the current set of Model Context Protocol tool annotations has four members:

- `readOnlyHint`
- `destructiveHint`
- `idempotentHint`
- `openWorldHint`

The set is under evaluation. One of the Interest Group's in-scope tasks is to assess whether these four annotations adequately serve the people who write MCP servers and the people who write MCP clients. Whether further static annotations deserve standardizing was listed as an open question in the same charter. Any change to the specification would have to go through the SEP proposal process, because the group itself only makes recommendations.